**The `FederationIssuer` object**

`FederationIssuer` is the object that the Claude API's Update Federation Issuer endpoint, `POST /v1/organizations/federation_issuers/{federation_issuer_id}`, returns. It represents a registered external OIDC identity provider (IdP) and records that the organization trusts this IdP for the RFC 7523 jwt-bearer grant. Its `issuer_url` must match the `iss` claim of the JWT exactly. An issuer named `github-actions`, for example, can have the URL `https://token.actions.githubusercontent.com`.